**TodoWrite missing on Sonnet 5 in Claude Code. Bug?**

Not a bug. Claude Code 2.1.233 made the todo and task-tracking tools unavailable on Opus 4.8, Sonnet 5, Fable 5, Mythos 5 and newer models. The affected tools are TaskCreate, TaskGet, TaskUpdate, TaskList and TodoWrite, which the changelog abbreviates as "TaskCreate/Get/Update/List, TodoWrite".

You can restore them on those models with an environment variable:

```bash
CLAUDE_CODE_ENABLE_TODO_TOOLS=1
```

With that variable set, Claude Code brings the tools back, TodoWrite included.